# A conversation after the terms were accepted: why is Enterprise Frontier Safeguards still off?

Two colleagues are rolling out Enterprise Frontier Safeguards (EFS), a beta feature of Claude Platform.

**Priya:** Our organization has access now, yet none of our workspaces uses EFS. Did something fail?

**Tomás:** Nothing failed. Getting access turns on the Compliance API for the organization, but it doesn't enable EFS in any workspace. An Organization Admin does that separately, one workspace at a time, in the Claude Console.

**Priya:** So access is only the first stage.

**Tomás:** It's the first of five. Next you add cloud resources, meaning storage buckets and encryption keys. Then you turn EFS on for a workspace, set a policy for new workspaces if you want one, and finish by checking the setup. The feature is available under our agreement with Anthropic, such as the Internal use only terms, the Commercial Terms of Service and the Service Specific Terms.

**Priya:** Can I enable it in the Default Workspace and be done?

**Tomás:** No, the Default Workspace can't use EFS. Remember too that once EFS is on in a workspace, it applies to every request to every model there. If only some of our traffic should be covered, that traffic needs its own workspace.

**Priya:** Who creates the bucket?

**Tomás:** A cloud admin. They run a setup file from the Claude Console, for Amazon S3 or Google Cloud Storage, which creates the bucket and a key and gives Anthropic access. The Organization Admin then connects that bucket and attaches any key. Afterward, reviewers from our own organization review Safety Cases.